**Security implications of `ttlMs` in SEP-2549**

`ttlMs`, the freshness period in milliseconds on Model Context Protocol (MCP) results, is set by the server. SEP-2549 (created 2026-04-09, Final) warns that a misconfigured or malicious server could set an excessively long TTL, causing clients to cache stale data for longer than desired. The proposal rates the security risk as minimal, since the TTL is a hint: clients can ignore it or re-fetch if they suspect changes. It adds that clients should be designed to handle unexpected TTL values gracefully. Authoritative requirements are in the current MCP specification.